**`roots/list` and `notifications/roots/list_changed` in SEP-2575**

`roots/list` is removed as a top-level server-to-client RPC by SEP-2575, a Final Model Context Protocol (MCP) proposal created 2025-06-18. A server that needs the client's roots MUST request them through the MRTR `ListRootsRequest` mechanism described in SEP-2322. MRTR is the route for server-initiated requests, which are scoped to a specific client request. `notifications/roots/list_changed` is removed as well: roots are fetched on demand, so a change notification has no purpose. SEP-2575 is a historical record, and the current MCP specification holds the authoritative requirements.